**Questions and answers: why Netomi's president says a sale can be a bad thing**

Netomi's Agentic Digital Experience (ADX) adapts an enterprise's website to each visitor in real time. These answers reflect the views of Justin Wexler, Netomi's President.

**When would a brand not want a sale?**
Wexler admits that the idea might seem counterintuitive, but he holds that sometimes a sale is a bad thing. The brand wins the moment. If the customer then returns the product and calls support, though, that person might swear off the whole brand.

**What is the main objective, if not the immediate purchase?**
Customer lifetime value. Wexler says digital teams can now direct how the collective judgment of the enterprise shapes millions of individual customer relationships, with lifetime value as the main goal.

**How are conflicting goals handled during a visit?**
According to Wexler, ADX weighs competing priorities across three areas, which are marketing, commerce, and service. It does this as customers explore, and it adapts the experience around them.

**Where do people exercise control?**
Teams work in Cortex, the Claude-powered interface in Netomi's ADX Studio product. Wexler describes them using it to direct the site's intelligence, to see how that intelligence behaves under different circumstances, and to refine priorities over time.

**Does a different experience for each person mean a different brand for each person?**
Wexler's vision of what he calls the agentic web says it does not. In his words: "Every customer has a unique experience, but they're all interacting with the same brand, grounded in its knowledge, values, and policies."